**Rolling out browser hand-offs when clients upgrade at different speeds**

Ingrid leads a platform team whose Model Context Protocol (MCP) server is used by several clients. She wants to start sending users to web pages, but some clients only show fill-in forms, and she fears a rewrite on all sides.

MCP proposal SEP-1036 (created 2025-07-22, status Final), which added URL mode to elicitation (server requests for user information), gives a migration path. Servers SHOULD check client capabilities before sending mode-specific requests, so her server looks for `url` under the client's `elicitation` capability first. Clients MAY initially support only form mode to maintain compatibility. Existing form elicitation implementations continue to work once the `mode` parameter is added, so her current `elicitation/create` form requests gain `"mode": "form"`.

SEP-1036 is a historical record; Ingrid should verify the plan against the current MCP specification.